After a network error, Kofi's recipe chatbot simply sends the user's question again, and some conversations now contain the same question twice. He uses a message thread, the beta helper in the Anthropic Ruby SDK that keeps the conversation on the server, and the correct retry depends on whether the thread kept the message.

The test is the length of `thread.messages`. If `send_message` or `stream` fails and `thread.messages` is longer than before the call, the message was kept, so the retry is `send_message` with no messages; sending it again would repeat it. If it is not longer, the same call is made again.

```ruby
question = {role: :user, content: "What can I cook with leeks?"}
before = thread.messages.length

begin
  reply = thread.send_message(question)
rescue StandardError
  reply = thread.messages.length > before ? thread.send_message : thread.send_message(question)
end
```